**Briefing: Anthropic's webinar on Claude in life sciences R&D**

"Claude for Life Sciences: Accelerating Discovery from Hypothesis to Breakthrough" is an Anthropic webinar available on demand. Its subject is how pharmaceutical companies and research institutions are transforming their research and development (R&D) operations with Claude, Anthropic's AI model.

**What is shown.** The webinar includes live demonstrations of three Claude capabilities: hypothesis generation, protocol optimization and bioinformatics analysis. Anthropic describes these as Claude's specialized life sciences capabilities in action, addressing actual challenges that research teams across the industry face.

**Who it is for.** Anthropic names two audiences. The first is people who are evaluating AI for their research teams. The second is people who already have deployments and are scaling them.

**What Anthropic says viewers take away.** According to Anthropic, both audiences leave with practical insights on achieving measurable outcomes in four areas:

- drug discovery
- experimental design
- literature analysis
- research efficiency

The three demonstrated capabilities and the four outcome areas are separate lists. Hypothesis generation, protocol optimization and bioinformatics analysis are what Claude is shown doing during the webinar, while drug discovery, experimental design, literature analysis and research efficiency are the areas in which Anthropic says the webinar offers insights on measurable outcomes.